Two seasons of notes about a sailing school's twelve dinghies have piled up in its maintenance agent's saved documents. One rudder repair is filed under three boat nicknames, and useful details from conversations with instructors never reached the notes. The developer dreads sorting it all by hand before spring.

Dreams in Claude Managed Agents is a job built for this kind of reorganizing. It reads two inputs. The first is a memory store, the collection of text documents that an agent reads and writes so that information persists across sessions. The second is the transcripts of past sessions. From those, the job writes a new, reorganized memory store.

For the sailing school, the inputs are the store of boat notes and the transcripts of the instructors' earlier sessions, and the output is a new store with the material reorganized.